Two messages sent from the same Claude for Government account can take very different amounts of the user's allowance. A brief question that opens a fresh conversation uses only a small share, whereas a request that generates lengthy output, or a message in a conversation that has grown long, takes a larger share. The difference exists because Claude for Government usage is not tallied per message: the allowance consumed is proportional to the work needed to answer.